**Readable progress from a Claude agent that isn't reasoning**

An application might want Claude to skip reasoning throughout a tool loop, both before its first call and once results arrive. The Claude API has two thinking types that match. If nothing in the way of thinking is wanted at either position, the type is `"disabled"`. If the interface should still receive progress updates that contain text after each tool result where they occur, while reasoning stays absent, the type is `"between_tools"`.